**`content` chunking controls citation precision**

The `content` array of a `search_result` block decides how narrow a citation from the Claude Messages API can be. The text block is the minimal citable unit, so smaller blocks allow finer-grained citations. With the two blocks below, `claude-sonnet-5-6` can cite the warranty line without the repair line.

```json
{
  "type": "search_result",
  "source": "kb://blender-support",
  "title": "Blender Support",
  "content": [
    {"type": "text", "text": "The warranty lasts two years."},
    {"type": "text", "text": "Repairs take about ten days."}
  ],
  "citations": {"enabled": true}
}
```